**What situations justify running my own sandbox for Claude Managed Agents?**

Three needs fit a self-hosted sandbox in Claude Managed Agents (beta), the option where a program you run, the worker, executes the agent's bash and file tool calls on your machines.

The first is working on data that can't leave your network. Files and processes remain on the worker, although whatever a tool returns to the model still reaches the Managed Agents service. The second is reaching internal services that have no public route, since bash, file, and worker-served custom tools run inside your network. The third is operating under your organization's own compliance and audit controls, because the tools run on hosts that you configure, log, and audit.